A freelance developer named Tomás has been asked to add "remind me later" to a gardening app's assistant, which runs on Claude through Amazon Bedrock. His first sketch has a single function that saves a reminder, and he wonders whether that is enough.

The reminder system in the Claude with Amazon Bedrock course uses tool use, where Claude requests custom functions that the developer writes, and it needs three of them:

- **Get the current date time**, because Claude might know the date but not the exact time.
- **Add duration to date time**, because Claude isn't perfect at date and time addition, especially many days ahead.
- **Set a reminder**, because Claude has no built-in way to set one.

Tomás's single function covers only the third job. For a request like "remind me to repot the fern in 45 days," he also needs the first two.